**Q: A user changed a saved preference from blue to green. What request will my memory handler have to support, and is a plain "OK" the expected response?**

The command to support is `str_replace`, which swaps one string for another in a file kept by the Claude API memory tool:

```json
{"command": "str_replace", "path": "/memories/preferences.txt", "old_str": "Favorite color: blue", "new_str": "Favorite color: green"}
```

`new_str` is optional. The same call without it deletes `Favorite color: blue` and puts nothing in its place.

The recommended success result says more than "OK". It is `"The memory file has been edited."` followed by a snippet of the edited file with line numbers. Other wording is allowed if your application needs it, since Claude reads whatever text the tool result holds.